`incident-sitrep` is the skill in Anthropic's claude-tag-oncall plugin that posts sitreps (situation reports) in a live incident channel, on ask or on a schedule. It finds the previous sitrep, reads the channel and findings since then, and re-reads the key signal. The result is a numbered one-screen post: status line, two-sentence TL;DR, impact with peak and now, since last sitrep, in progress with owners, needs, next update, one chart and links. Its facts come only from people in the channel or Claude's own fresh read, never from Claude's own guess at cause or recovery time.